An event-ticketing company's engineer wants a weekly view of one colleague's recently active Cowork cloud sessions. She asks for most-recent activity and a single user ID in the same call, and a 400 comes back.

The Compliance API remote session list (`GET /v1/compliance/apps/sessions/remote`, Claude Enterprise organizations only) restricts this ordering. With `order_by=updated_at`, the `updated_at.*` bounds are allowed and `organization_ids[]` is the only other filter, so `user_ids[]`, `project_ids[]` and `created_at` ranges all cause a 400. The rule also runs the other way: an `updated_at.*` filter sent without `order_by=updated_at` returns a 400.

She should drop `user_ids[]` and match on each entry's `user.id` in her own code. Two more limits apply. On the first page, `updated_at.gte` or `updated_at.gt` must be within the last 30 days, and requests in this order have a rate limit of their own.